A paralegal has been asked to gather paperwork before her supervising attorney sets up an AI governance assistant, and she wants a list of what to pull.

For the ai-governance-legal plugin in Anthropic's claude-for-legal repository, the cold-start-interview skill asks for seed documents, meaning the team's existing materials that the plugin learns from. It names these:

- the AI policy or acceptable use policy, as a URL or a file
- a prior impact assessment
- key vendor AI agreements
- a model inventory or an allowlist/blocklist, if they exist

The skill tells Claude to read all the documents that are provided. If the company's policy is published on a web page, the paralegal can supply the URL in place of a file. An inventory or allowlist/blocklist is requested only where the company has one.